**`message-threads-2026-08-12` must accompany `thread`**

`message-threads-2026-08-12` is the beta header value that a Claude Messages API request has to carry when it uses message threads, the feature that keeps a conversation on the server so later turns send only new messages. The requirement follows from the feature being in beta. It applies alongside the body parameter, whether the request starts a thread with `"thread": {"type": "create"}` or extends one with the `continue` type.